# Troubleshooting an enforced Claude Approvals check

Claude Approvals posts a GitHub check that reports who still has to approve a pull request. These symptoms can appear after `mode: observe` is removed from `.claude/approvals.yml`.

**The title still starts with "(observe mode)" or "Observe mode ended".** The pull request needs a rerun. Once five minutes have passed since the policy change merged, comment `@claude approvals rerun` on it. For a pull request from a fork, read the change first and include the latest commit's full SHA.

**A pull request into a non-default branch waits on a check that hasn't appeared.** An enforced policy covers branches besides the default one, which is why each branch to be gated gets listed before the switch. On such a branch, a pull request without any covered file gets no check, so the required check waits.

**A check that needs Claude's review stopped passing.** See whether Code Review has hit its spend limit, either for the organization or for the repository. If it has, raise the limit or wait until it resets.

**GitHub accepted a check that the Claude app didn't report.** Look at the required check's source. When it is **any source**, a check named **Claude Approvals** from elsewhere is accepted. Set the source to the Claude app. In GitHub's API, use the ID `1236702` as `app_id` in a branch protection rule or as `integration_id` in a ruleset.

**It is unclear whether enforcement works.** Under either starter policy, a change in `.claude/` takes two people. Open a pull request that modifies a file there and let the check finish. Its title should be **Waiting on human review from any person (1/2)**, and the merge box in GitHub should list the check as required.